**`config/mcp-proxy.yaml` for MCP tunnels**

`config/mcp-proxy.yaml` configures the proxy in the Docker Compose deployment of MCP tunnels on Claude Platform (research preview). The reference version sets the listen address, log level, tunnel domain, TLS certificate and key paths, and routes. The programmatic-access install includes `shutdown_timeout: 30s`, which the manual install's version leaves out.

```bash
cat > config/mcp-proxy.yaml <<EOF
listen_addr: ":8080"
log_level: info
shutdown_timeout: 30s
tunnel_domain: ${TUNNEL_DOMAIN}
tls:
  cert_file: /data/tls.crt
  key_file: /data/tls.key
routes:
  echo: http://hello-mcp:9000
EOF
```

Compose mounts the file read-only into the `mcp-proxy` container at `/etc/mcp-gateway/config.yaml`, next to the `./data:/data:ro` mount.